A business that wants outside help to buy Claude, deploy it, or build with it can turn to firms that Anthropic counts as services partners and resellers. Anthropic describes these firms as a network and lists them in one place that businesses can browse. That listing, presented on claude.com/partners, is the services and reseller partner directory.